**How do I declare the bash tool in a Claude API request?**

Add an entry to the `tools` array of your Claude Messages API request (`POST /v1/messages`) with two fixed values: `type` set to `"bash_20250124"` and `name` set to `"bash"`.

```json
"tools": [
  { "type": "bash_20250124", "name": "bash" }
]
```

You don't pick the name the way you would for a custom tool. It has to be `"bash"`, and that is the name the model uses when it calls the tool in `tool_use` blocks. The definition has no `input_schema` field for you to write. Its optional fields are `allowed_callers`, `cache_control`, `defer_loading`, `input_examples` and `strict`.